**New to Claude Tag. Is there a machine running the entire time my Slack thread is open? What happens if I come back tomorrow?**

The machine doesn't stay up. Claude Tag runs commands and keeps a task's working files on a computer called a sandbox, and that sandbox is released a few minutes after the session finishes its turn.

When you reply tomorrow, the same session resumes in a fresh sandbox. A thread's session keeps resuming like this for as long as people use the thread, unless it is restarted, fails, or is deleted. The conversation carries over, but files that existed only in the old sandbox do not. Claude recreates those if you ask.